A `completed` result with empty `content` is valid in async tools on the Claude Messages API, but it is not the recommended way to end a call. When an earlier result with `status: "running"` already delivered the last output, a final result with no `content` might lead Claude to call the `wait` tool for more. A short sentence is the better ending:

```json
{
  "type": "tool_result",
  "tool_use_id": "toolu_01",
  "content": "Job 12 has finished.",
  "status": "completed"
}
```